Starting right away and scaling as a workload grows are two benefits Anthropic claims for teams that use its Claude models through Google Cloud. It ties both to serverless infrastructure that scales along with the workload and, in Anthropic's words, "provides exceptional performance." This serverless setup belongs to Claude on Google Cloud, which Anthropic calls simple to deploy and made to scale.